Three exports feed a production day in the claude-for-manufacturing morning plant pulse: planning, production output and downtime. Unless all three cover the whole production day, the pulse day record sets `data_complete` to false. Every input that is missing, stale or partial is then named in the `gaps` list, which can be empty only on a complete day. Separately, a record may have been written by the first run's back-fill instead of by that day's own run, and the boolean `backfilled` is true in that case.